To keep the built-in tools of a Claude Managed Agents agent while turning off web access tools, name `web_fetch` and `web_search` with `"enabled": False`. Those per-tool switches go in the `configs` list. The permission policy is set elsewhere in the same entry, inside `default_config`. Both keys belong to the toolset entry whose type is `agent_toolset_20260401`, shown here in a Python call to the beta agents API.

```python
agent = client.beta.agents.create(
    name="Code Reviewer",
    model="claude-opus-5-6",
    tools=[{
        "type": "agent_toolset_20260401",
        "default_config": {"permission_policy": {"type": "auto"}},
        "configs": [
            {"name": "web_fetch", "enabled": False},
            {"name": "web_search", "enabled": False},
        ],
    }],
)
```